Marisol runs operations for a small logistics firm and has been asked to let @Claude, the agent that responds when tagged in a connected chat surface such as Slack, work with a common outside service. She expects to enter a credential, write a network rule and register a server by hand, and she worries about getting one of them wrong.

The `config-guide` skill of the claude-tag-troubleshoot plugin, in the GitHub repository anthropics/claude-tag-plugins, describes a shortcut called a preset. A preset is a one-click integration template in the admin UI. Selecting it creates the credential, the network rule and, where applicable, the MCP server entries that a common integration needs, so none of those pieces has to be hand-authored. Marisol finds presets under claude.ai → admin settings → Claude in Slack, after choosing the identity profile that should carry the integration.